**I'm a little nervous about this one. If I hook Microsoft Ads Skills by PaidSync.ai up to my live account, it can just start changing campaigns on its own, right?**

Not according to the plugin's listing, which says the skills ask for your approval before any change. You also have a choice about whether to work live at all. Microsoft Ads Skills by PaidSync.ai runs in two ways: from your Microsoft Advertising reports, or live through the PaidSync connector bundled with the plugin. That connector, listed as Paidsync, connects to `mcp.paidsync.ai`. Someone who only wants analysis can supply reports, and someone who wants the skills to work against the account itself can use the connector.